Someone who has used up their five-hour session limit in Claude, or only part of it, can have that limit returned to full right away if their account holds the matching offer. Eligible plans get such offers, known as limit resets, from time to time, and using one is irreversible. The type that immediately refills the session limit is called the five-hour reset.